On hard cases, an insurance claims assistant lets Claude get a second opinion from another model. The developer recently added photo-analysis jobs that run in the background, and now Messages API requests come back with a 400 `invalid_request_error` containing `cannot be used as an advisor in a request that uses async tools`.

The second opinion comes from the advisor tool, and the background jobs are async tools: the request has the wait tool, a running result, or a late result. The advisor tool's `model` doesn't support async tools.

Two fixes exist. The developer can set the advisor tool's `model` to an advisor model that supports async tools, or remove the advisor tool from `tools`. Both need care mid-conversation: if `messages` have thinking blocks, either change can fail the prefix check. Removing the advisor tool also has conditions of its own for multi-turn conversations, which are worth checking first.